Five suppliers have answered Rajesh's request for bids, and each sent a long document. His procurement team has a written list of what it looks for, so he reads every pitch with that list open in a second window and scores it by hand.

Vendor review is the matching agent idea in the Agent SDK workshop (anthropics/agent-sdk-workshop). Its job is to evaluate a vendor proposal against internal criteria.

Of the workshop's ten ideas that work with the existing tool library, this is the only one mapped to a single tool category, `knowledge`. It uses two sub-agents, `verifier` and `classifier`. A developer helping Rajesh can therefore begin with that one category and those two sub-agents, with no new tool to write.